**Can I classify my whole app as non-promptable if its main Claude feature is fixed?**

*Our app mostly produces a fixed recap where we write the instructions. There's also an open chat. One classification for the app, right?*

No. On Claude Platform, each offering within a product gets its own classification. An offering is promptable when your customers give Claude open-ended instructions and get open-ended output, and non-promptable when it reliably limits either or both.

In your app, the fixed recap is non-promptable and the open chat is promptable. The recap's status doesn't extend to the chat. This matters when you offer customers Enterprise Frontier Safeguards (EFS) or, on certain models, zero data retention (ZDR), because each offering's classification sets which customers it can serve.